Custom data retention settings in a Claude Enterprise organization continue to apply to a user's data after that user is removed. Whatever custom retention the organization has configured still governs the removed user's data. There is one exception: custom data retention doesn't cover the memory of members who have left the organization. This rule is specific to Enterprise organizations.